Sometimes an OTLP endpoint simply declines a batch of Claude API spans, for example because the request is too large for it or comes in a format it won't accept. Wrong credentials likely give 401 or 403, a wrong path 404, and overload or rate limiting 408, 429, or 5xx. A refusal of the request itself is the likely meaning of any remaining 4xx code, the delivery error known as "HTTP error (another 4xx status)".